A product designer has a working prototype of a web page and wants a colleague in another city to click through it this afternoon. She would rather run it somewhere in the cloud than on her own computer, and she needs a link she can send.

The blaxel-sdk skill in the Blaxel plugin, listed in the Claude plugin marketplace, is meant for this kind of task. Its listing says to use it when creating cloud sandboxes, which it identifies as microVMs, for three purposes: to run code, to start dev servers and to generate live preview URLs. The designer's plan uses all three, since the prototype's code runs in the sandbox, a dev server serves it, and a live preview URL gives her colleague the link. She obtains blaxel-sdk by selecting Add to Claude on the Blaxel plugin's marketplace page.